**The reserved-name check for Claude Code marketplaces**

The reserved-name check compares a marketplace's name against the names reserved for official Anthropic marketplaces and requires an `anthropics` GitHub repository as the source for those names. Claude Code runs it each time a marketplace (a plugin catalog) loads or refreshes. A marketplace that fails stops loading, and so do the plugins installed from it. Versions before v2.1.205 ran the check only at the moment the marketplace was added, which let an entry registered before its name became reserved keep loading.